**Does Anthropic publish anything about minors and Claude?**

*Hi all! I'm new to building on Anthropic's models, and my tutoring app is meant for teenagers. Is there official guidance on kids, or am I on my own here?*

Official guidance exists, and it sits in the Safeguards collection of the Claude Help Center. Four articles there deal with protecting minors:

1. "Responsible Use of Anthropic's Models: Guidelines for Organizations Serving Minors"
2. "Child safety guidance for developers"
3. "CSAM Detection and Reporting" (CSAM stands for child sexual abuse material)
4. "Age assurance on Claude"

For a tutoring app aimed at teenagers, the first two titles match your position most directly, because you are both a developer and an organization whose product serves minors.